A corporate trainer rehearsed by filling in all the exercise code herself, and she needs the project back to blank for her class without losing the agents she created. In Anthropic's Research Desk workshop for Claude Managed Agents, this command handles it:

```bash
npm run seed -- NVDA AMD --reset
```

Besides analyzing the tickers, it clears `head_session_id` so the live chat starts a fresh conversation, and it clears the progress file of the bundled coach. It also restores the workshop's TODO stubs by running `git checkout HEAD -- .` and `git clean -fd src`, scoped to the `research-desk` directory.

Her uncommitted code changes in that directory are discarded. Two things survive because they are gitignored: `outputs/` and `desk.json`, the file that records the ids of her resources.